**Can a specialist agent be given broader web access than the session's agent?**

It cannot. A developer might want one subagent to read `example.net` while the agent that the session runs allows only `example.com`. Adding `example.net` to the subagent's own allow list does not open that site, since the session agent's current lists are enforced on the subagent's thread too. Multiagent sessions in Claude Managed Agents, a beta product, let a listed agent's `allowed_domains` or `blocked_domains` only reduce the reachable hosts. The rule applies to agents in the `predefined_agents` list of `subagents`.